Renata leads a mobile team and often has several Claude Code jobs running unattended. She had two complaints: she had to keep checking whether any job was stuck or done, and finished jobs paused to ask before sharing their code.

Claude Code 2.1.198 addressed both for background agents, the sessions shown in the `claude agents` view. Sessions there now fire the `Notification` hook when their state calls for attention. A session that needs input fires it with `agent_needs_input`, and a session that finishes fires it with `agent_completed`. Renata can use that hook to find out about either event.

For the second complaint, background agents launched from `claude agents` now commit, push and open a draft PR (pull request) when they finish code work in a worktree, instead of stopping to ask. This applies to agents launched from that view whose work was done in a worktree.